A wedding-seating planner lets its main model get a second opinion from another Claude model when family constraints conflict. An admin screen offers a list of models for that consulting role, filled in back when the product ran on Claude Sonnet 5.

This setup uses the advisor tool, and the consulted model is the advisor. Moving the planner to Claude Sonnet 5.5 (`claude-sonnet-5-5`) affects the list. At the model's launch on September 28, 2026, the advisor tool rejected three models as advisors:

- Claude Opus 4.8
- Claude Opus 4.7
- Claude Sonnet 5

This was one of five ways that code written for Claude Sonnet 5 could break on Claude Sonnet 5.5. The developer should remove those three entries from the admin screen, update any saved configuration that names one, and test the replacement advisor before switching the main model.